**The Anthropic SDK refreshes access tokens on its own, so a two-hour GitHub Actions job needs nothing extra. Am I missing something?**

You're missing the file that the refresh depends on. Under Workload Identity Federation (WIF), the SDK trades GitHub's OIDC token for an Anthropic access token, and on each refresh it rereads `ANTHROPIC_IDENTITY_TOKEN_FILE`. GitHub's token expires roughly 5 minutes after it is issued, so a copy written at the start of the job goes stale.

When a job runs longer than the Anthropic token's lifetime, keep the file current. Rerun the fetch step periodically, or wrap this command in a background loop:

```bash
curl -sS -H "Authorization: Bearer $ACTIONS_ID_TOKEN_REQUEST_TOKEN" \
  "$ACTIONS_ID_TOKEN_REQUEST_URL&audience=https://api.anthropic.com" \
  | jq -r .value > "$ANTHROPIC_IDENTITY_TOKEN_FILE"
```

The request URL remains valid for the whole job.